**Q: We have just one entry in `managedMcpServers` and plan to move it into a plugin for SSH remote sessions. I figured emptying the list changes nothing else. Correct?**

Not quite. Removing your last server from `managedMcpServers` in Claude Desktop has a side effect: Code sessions again load the MCP servers that users define in Claude Code's own configuration. On an SSH host, that configuration includes places such as the SSH user's `~/.claude.json` or a project's `.mcp.json`. Since the server you're moving into a marketplace plugin is your only managed one, the move triggers this change, so decide beforehand whether you want those user-defined servers loading in Code sessions.